`text` and `input_json` are two event types seen when iterating a `client.messages.stream()` stream in the Anthropic Python SDK for the Claude API. A `text` event holds response text in `event.text`. An `input_json` event holds a fragment of a tool's input in `event.partial_json`, and that fragment arrives immediately when the tool definition has `eager_input_streaming` set to `True`.

```python
for event in stream:
    if event.type == "text":
        print(event.text, end="", flush=True)
    elif event.type == "input_json":
        print(event.partial_json, end="", flush=True)
```